A developer with low Claude API spend may profile the workload, size caching, batching, input trimming and model changes, and find that none of them saves enough to justify test runs. The review has still done its job. Instead of padding the report with marginal changes, state the outcome directly: the shortlist is empty, and the successful finding is that nothing here is worth changing.